Ten seconds is all that a partner's server will wait for a webhook reply from a PHP invoice-categorizing service. The developer gave the Guzzle HTTP client behind the Claude client a 5-second timeout and assumed the Claude call would always finish well inside that window. Occasionally the partner still hangs up first.

In the Claude API PHP SDK, an HTTP client timeout doesn't cap the total time of a call, because an attempt that times out is retried. Wall-clock time can reach the timeout times (`maxRetries` + 1), plus backoff, the pause between attempts. With the default `'maxRetries'` of 2, a 5-second timeout allows three attempts, which is 15 seconds plus backoff.

To fit a deadline, work backward from that formula. Shorten the Guzzle `'timeout'`, lower `'maxRetries'` in `requestOptions:`, or do both, and leave room for backoff.